**Specification: a release gate for MCP tunnel deployments (Claude Enterprise)**

*Why the gate exists.* Anthropic's release workflow signs three artifacts of the MCP tunnel stack: the Helm chart, the `tunnel-gateway` image (the proxy) and the `tunnel-client` image. No deployment tool enforces this. Helm, Argo CD and Docker all skip the signatures, so the gate runs ahead of every install and every upgrade.

*Inputs.* The operator supplies the chart version and three digests, each starting with `sha256:`. They are copied from the MCP tunnel releases page. Values read from the registry are rejected, because an older signed release passes the signature check too. If Anthropic's signing identity changes, the operator takes the new `--certificate-identity-regexp` value from that same releases page.

*Procedure.* With cosign 3 or later, the gate checks the signature and then the provenance attestation of each artifact, stopping at the first failure:

```bash
(
  set -- \
    --certificate-identity-regexp '^https://github\.com/anthropics/(mcp-gateway|tunnel)/\.github/workflows/publish\.yml@refs/heads/main$' \
    --certificate-oidc-issuer https://token.actions.githubusercontent.com
  for REF in \
    us-docker.pkg.dev/anthropic-public-registry/charts/tunnel@<chart-digest> \
    us-docker.pkg.dev/anthropic-public-registry/images/tunnel-gateway@<gateway-digest> \
    us-docker.pkg.dev/anthropic-public-registry/images/tunnel-client@<client-digest>
  do
    cosign verify "$@" "$REF" > /dev/null &&
      cosign verify-attestation --type slsaprovenance1 "$@" "$REF" > /dev/null &&
      echo "Verified $REF" || exit 1
  done
)
```

*Pass condition.* The output contains three lines beginning with `Verified`. The deployment then proceeds by those digests, and a team that uses a private registry copies the release there.

*Fail condition.* Two, one or zero `Verified` lines block the release from deployment.

*Scope.* The gate covers published artifacts only. Images that a team rebuilds, for instance to trust a forward proxy's certificate authority, have no signature from Anthropic.